Admin API credentials are mandatory for the Claude Code Analytics API, and they come in three accepted forms. One is a Console Admin API key. Another is an access token carrying the `org:admin` scope. The last is a personal or service account key scoped to the organization, which holds the same permissions as the user or service account it belongs to. Any key scoped to a single workspace, workspace keys included, doesn't work.